On EKS, the RuntimeClass for Claude Managed Agents sandbox pods does not have to exist before the install, because the `cma-sandboxes` chart makes one for the `runsc` node group. That behaviour is switched off with `runtimeClass.create: false`. On any platform, pods run under `gvisor` unless told otherwise; `kubectl get runtimeclass` prints the names available in the cluster, and a different one, such as another sandboxed runtime's, goes in `runtimeClass.name`.